Six electricians log their jobs in one shared spreadsheet, and their dispatcher finds "done", "Finished" and "complete" all in the same status column. He wants people to pick from a fixed list, and he wants overdue jobs to stand out at a glance.

He is describing a tracker with controls on its entries, which is the subject of `google-sheets-data-validation`. This skill belongs to the Google Sheets Skills - Automations.app plugin in the Claude marketplace, and it is for designing Google Sheets trackers with validation rules, dropdowns and conditional formatting. Validation rules check what gets entered in a cell, a dropdown supplies the fixed list of statuses, and conditional formatting changes a cell's appearance when a condition is met, such as a job being overdue.